Ilya maintains a C# admin console pinned to 13.12.0 of the `Anthropic` package. A colleague asks for a screen to manage the company's outside storage connection, plus an alert when it breaks and when it comes back. Ilya finds nothing for it in autocomplete.

The pinned version is one release too old. Version 13.13.0 (2026-11-23) of the Anthropic C# SDK added External Storage to the Admin API beta, so the screen would rest on a beta feature. The same release added webhook events for external storage failure and recovery, which fit the alert.

Going one step further brings more administration features. Version 13.14.0 (2026-11-24) added Google-managed data controls for Google Cloud projects, Google-managed data controls for user profiles, and support for compliance review cases, notices and items.